Whether a Claude Files API file has an expiry can be read from the object that the Anthropic PHP SDK returns: a `null` value means that it has none. The old beta header changes what comes back, since a request carrying `files-api-2025-04-14` receives the expiry field only for files where one was set. The recommended form is `$client->files` with no beta header, on SDK 0.43.0 or later. The property to inspect is `expiresAt`, for example with `$file->expiresAt?->format(DATE_ATOM)` on an uploaded `$file`.